**Stopping reuse of MRTR state by the wrong user, time or request**

Server-issued state in MCP can be replayed in three ways: by another user, after too much time, or on an unrelated request. The 2026-07-28 specification recommends (SHOULD) one countermeasure for each. Embedding the authenticated principal catches the first, a short TTL catches the second, and a request identifier, for instance the method name plus a digest of salient parameters, catches the third. All three go inside the integrity-protected `requestState` payload of Multi Round-Trip Requests (MRTR) and are checked when it comes back. Even together they do not make the state single-use.